The `break` in a PHP loop that tails a Claude Managed Agents event stream is guarded by two tests. The event type must be `session.status_idle`, and the stop reason type must be something other than `requires_action`, which is the reason given when the session is waiting on your code. After the loop, `$stream->close()` closes the stream that `$client->beta->sessions->events->streamStream()` returned.

```php
foreach ($stream as $event) {
    // handle the event
    if ($event->type === 'session.status_idle' && $event->stopReason->type !== 'requires_action') {
        break;
    }
}
$stream->close();
```